Accountants who use a tax preparation product write long, technical support messages. One asks why a depreciation schedule changed after an amended return was imported. The vendor has dozens of specialist queues, and picking the right one means following the tax question itself.

Claude Haiku 5.5 (`claude-haiku-5-5`) suits ticket routing because it is the fastest and most cost-effective current model, and at `low` effort it handles simple, high-volume classification. A developer may opt for the larger Claude Sonnet model instead when the classification problem requires any of the following:

- deep subject matter expertise
- a large volume of intent categories
- complex reasoning

The tax vendor's tickets show all three, so Sonnet is worth considering. The decision still comes down to the trade-offs among cost, accuracy, and response time.